**Grouping and recognizing eval cases**

To organize related test cases for a Claude Code plugin, put their directories inside a parent that contains neither a `prompt.md` nor a `case.yaml`. Either of those files is what makes `claude plugin eval` (available from v2.1.269) treat a directory as a case, with one directory for each case.

```text
evals/
└── <group>/           # not a case
    ├── <case>/
    │   └── prompt.md
    └── <case>/
        └── case.yaml
```

The whole suite sits in the plugin's eval directory, named `evals/` if you haven't configured a different one.